Two colleagues at a small family office share the job of following Indonesian equities. One works in English, the other prefers Bahasa Indonesia, and both want answers drawn from actual exchange figures. According to its Claude marketplace listing, the Invezgo connector accepts questions in plain English or in Bahasa Indonesia and returns answers backed by real market data. The listing says coverage extends to every stock (saham in Indonesian) and index listed on the Indonesia Stock Exchange (IDX), and it names the IHSG/JCI and LQ45 indices among them. Each colleague can therefore ask about a single company or a whole index in the language that comes more naturally. Using it requires an OAuth sign-in and an Invezgo account on an active ADVANCE, PRIME, MAX or ELITE plan.